A `restart to apply` message after accepting a plugin offer in Claude Code means that you need a new session before the language server loads. The offer comes from the **LSP plugin recommendation** dialog, shown when a language server binary is on `PATH` without the code intelligence plugin that uses it. The option that puts that plugin in place for your user account is **Yes, install**.